`id`, `filename` and `size_bytes` are attributes on each file object that `client.files.list()` yields in the Anthropic Python SDK. The `id` is the value other Claude Files API calls take and the one placed in `file_id` within Messages API content blocks. `filename` gives the file's name, and `size_bytes` gives its size in bytes. The Files API is out of beta and requires SDK 0.124.0 or later for `client.files` with no beta header.

```python
import anthropic

client = anthropic.Anthropic()

for f in client.files.list():
    print(f"{f.id}: {f.filename} ({f.size_bytes} bytes)")
```